**MCP tool schemas and Amazon Bedrock**

MCP tool definitions, the descriptions of tools that an MCP server returns to a client, follow the MCP spec's own format for tool schemas. That format is slightly different from the one Amazon Bedrock requires, so the definitions do not exactly match what Claude expects there. An application using Claude through Bedrock therefore converts MCP tool definitions into the Bedrock format before sending them to Claude.